# How to switch Claude Code to fullscreen in the middle of a conversation

Fullscreen rendering, a research preview in the Claude Code CLI, can be turned on without starting over.

1. Run `/tui` by itself to print the active renderer.
2. Run `/tui fullscreen`. Claude Code saves the `tui` setting and relaunches in fullscreen.
3. To return to the classic renderer later, run `/tui default`.

## What survives the relaunch

- The conversation as it appears on screen
- Your permission mode and effort level
- The model you most recently chose with `/model`
- Rules passed with `--allowed-tools` or `--disallowed-tools`
- The `--agent`, `--agents`, `--append-system-prompt`, and `--system-prompt-snapshot` flags
- A `--chrome` or `--no-chrome` launch flag, so Chrome integration stays as you chose for this session

## If you used `/rewind`

"As it appears on screen" matters after a rewind. The relaunch begins at the rewound point, not at the end of the longer transcript saved on disk. Rewind past your last three messages and the new session opens without them. Rewind to before your first message and it opens with an empty conversation.

## If the switch is refused

Some restrictions can't be handed to the restarted process:

- Launch flags such as a `--system-prompt` replacement, a `--tools` allowlist, or `--setting-sources`
- Deny or ask rules that a hook or SDK permission update added for this session only

When one of these is present, Claude Code prints `Cannot switch renderers in this session` along with the reasons. Nothing is switched and nothing is saved.